PDF.net, a plugin in the Claude marketplace, edits PDFs in place. The examples given in its listing are changing text, fixing dates and filling forms. In-place editing means that the change is made to the PDF itself, and the listing sums this up as "no Word roundtrip": the user does not convert the file to Word, edit it there and convert it back.